Built for Claude Enterprise organizations, the Claude Enterprise Analytics API covers the organization as a whole and spans several Claude products: chat, projects, Claude Code, and more. It reports three kinds of data, namely engagement, adoption, and cost. Calls to it authenticate with an Analytics API key, a key type that is created in claude.ai rather than in the Claude Console.